For a patent-search assistant, a developer must assemble the server call that starts a client firm's agreement to pay for Claude. In Linked billing (Claude Platform OAuth, beta) this is the pushed authorization request to `https://auth.claude.com/v1/oauth/par`. It carries the app's client ID and a client assertion, the firm's user profile ID, the scope, the registered redirect URI, the `state`, and a code challenge made from the PKCE verifier. Two more fields mark it as Linked billing: `connection_type` and `connection_auth_target`. The JSON body in Python:

```python
body = {
    "response_type": "code",
    "client_id": CLIENT_ID,
    "redirect_uri": "https://app.example.com/claude/billing/callback",
    "scope": "billing:attribution",
    "connection_type": "organization_shared",
    "connection_auth_target": "platform",
    "user_profile_id": user_profile_id,
    "state": state,
    "code_challenge": code_challenge,
    "code_challenge_method": "S256",
    "client_assertion_type": "urn:ietf:params:oauth:client-assertion-type:jwt-bearer",
    "client_assertion": client_assertion,
}
```

Endpoints and parameters can change while the service is in beta.